Back when her company used the standalone Claude Science desktop app, an Enterprise administrator allowed only senior engineers to connect to servers over SSH. The app has since closed and Claude Science has moved into Claude. She wonders whether interns can now get in.

Her role-based SSH limit still applies to chats and Cowork tasks, provided the standalone app was turned on when it closed.

The gap is old software. Claude desktop app versions earlier than 18.57950.2 apply neither the role limit nor the organization's **SSH** setting, so she has members on those versions update.

HIPAA organizations, and members behind a proxy that changes or removes standard browser headers, need version 20.35637.0 or later once it's available, since earlier versions stopped applying the limit for them. Until they update, she can turn off **SSH** for the whole organization.